**Q: Is there anything in Claude's own interface that shows what an MCP prompt feels like to a user?**

Yes. Look below the chat input in Claude's interface, where workflow buttons let users quickly start common tasks like writing, learning or coding. Those buttons illustrate the pattern behind prompts in the Model Context Protocol (MCP).

An MCP prompt is a predefined workflow that the user controls. The workflow is set up ahead of time, and it begins when the person takes a direct action, which in this case is clicking a button. Menu options and slash commands are other ways to trigger one. If you want your users to have a similar quick start for common tasks, offer prompts from your MCP server.